**Telling Managed Agents IDs apart by prefix**

*My logs are full of long IDs from the Claude API and I keep mixing them up. Is there a pattern?*

Look at the characters before the underscore. In Anthropic's Create Deployment example for the Managed Agents beta (`POST /v1/deployments`), four kinds of object each have their own prefix:

- `depl_` is a deployment, e.g. `depl_011CZkZcDH3vPqd7xnEfwTai`.
- `agent_` is an agent, e.g. `agent_011CZkYpogX7uDKUyvBTophP`.
- `env_` is an environment, passed as `environment_id`, e.g. `env_011CZkZ9X2dpNyB7HsEFoRfW`.
- `vlt_` is a vault, listed in `vault_ids`, e.g. `vlt_011CZkZDLs7fYzm1hXNPeRjv`.

An environment defines the container configuration for the deployment's sessions, and a vault supplies stored credentials to them.